The Domains step of the Claude for Government setup wizard is where a tenant administrator claims and verifies the agency's email domain. Begin with the agency domain found in your own email address. If it isn't verified yet, type it in and select Claim, and the page displays a DNS record. The agency's DNS administrator publishes that record, and after it is live you finish by selecting Verify now.